`anthropic-workspace-id` is a response header that shows which workspace handled a request. A platform offering zero data retention (ZDR) on Covered Models under Legacy ZDR uses it to check its setup before sending customer traffic: it sends a test Covered Model request through both its "Eligible customers" and "All other customers" workspaces and reads the header. The platform also confirms on the Claude Console's Data retention page that "All other customers" has 30-day retention and "Eligible customers" doesn't.